A market-research service for small coffee roasters already has a saved agent that gathers background material, running on `claude-haiku-5-5`. Its developer now wants a second agent on a different model to plan each report and pass the legwork along, without writing routing code.

Multiagent orchestration in Claude Managed Agents (beta header `managed-agents-2026-04-01`) covers this. Create a lead agent whose `multiagent` block names the existing researcher as a subagent. In Python:

```python
lead_agent = client.beta.agents.create(
    name="lead",
    model="claude-opus-5-6",
    tools=[{"type": "agent_toolset_20260401"}],
    multiagent={
        "type": "multiagent_20261001",
        "subagents": {
            "type": "enabled",
            "predefined_agents": [{"type": "agent", "id": research_agent.id}],
        },
    },
)
```

A listed agent uses its own configuration, model included, so the researcher stays on `claude-haiku-5-5` while the lead runs `claude-opus-5-6`. On Amazon Bedrock, the `multiagent` block takes only the `coordinator` type, and `multiagent_20261001` is not available.